**`always_ask` on a toolset in Claude Managed Agents on Amazon Bedrock**

The `always_ask` permission policy makes each tool call wait for approval. In Claude Managed Agents on Amazon Bedrock (beta), requiring a person's approval for a toolset means setting this value in two places:

```json
{"type": "always_ask"}
```

The first place is the toolset's `default_config.permission_policy` (`defaultConfig.permissionPolicy` in Java and PHP, `DefaultConfig.PermissionPolicy` in C# and Go). The second is every per-tool entry in the toolset's `configs` (`Configs` in C# and Go) that names another policy. For a new agent, both settings go in the request that creates it.